An operations analyst at a retail chain is building a table of how Claude Tag is actually configured across all of the organization's Slack workspaces, counting values that a workspace picks up from elsewhere. The Claude API's beta List Slack Workspaces endpoint supports this through `include_inherited=true`:

```
GET /v1/organizations/claude_tag/slack_workspaces
```

When he passes `include_inherited=true`, the `settings` of each listed workspace holds what applies in that workspace. Working that out depends on reading the settings levels that values come from. If one of those levels could not be read, the request fails with 503 rather than resolve against it. His script should treat a 503 as a failed request and leave the table unfilled for that run, since the endpoint returned no resolved settings.